# Four questions from a first week with Claude in Rust

These answers apply to the Anthropic Rust SDK, the async client library for the Claude API. It is in beta, and minor releases before version 1.0 can include breaking changes.

**How long does a call wait before giving up?**

Ten minutes, unless you say otherwise. The `timeout()` method changes the limit at two levels: on the client builder it sets the default for every request, and on a single call it applies to that request.

```rust
let client = ClientBuilder::from_env()
    .timeout(Duration::from_mins(1))
    .build()?;

let message = client
    .messages()
    .create(params)
    .timeout(Duration::from_secs(20))
    .await?;
```

**Does `client.models().list(...)` give me every model?**

A list method hands back a single page. Chain `auto_pager()` onto it to walk through all items, and the SDK requests further pages as the loop needs them.

```rust
let mut models = client.models().list(ModelListParams::new()).auto_pager();
while let Some(model) = models.try_next().await? {
    println!("{}", model.id);
}
```

**Where are the HTTP status and headers?**

Insert `with_response()` before `.await`. The result exposes `status()`, `headers()` and `into_body()`, and the body is the message that you asked for.

```rust
let response = client.messages().create(params).with_response().await?;
println!("{} {:?}", response.status(), response.headers());
println!("{}", response.into_body().text());
```

**Can I reach an endpoint that has no method in the SDK?**

Yes. The client has `get()`, `post()` and the other HTTP methods. Here `/v1/widgets` stands in for the path that you need:

```rust
let body = json!({ "name": "my-widget" });
let widget: Value = client.post("/v1/widgets").json_body(&body).await?;
```